When Claude Code runs inside a dev container (an isolated Docker development environment), the `~/.claude` directory holds its authentication token, user settings, and session history. A second location, the `~/.claude.json` file, sits outside that directory and records account details, personal MCP servers, and per-project trust. Both live in the container's home directory, which a rebuild discards by default, so every engineer has to sign in to Claude Code again afterward.